Cost figures for an eval of a Claude API app leave out part of the spend if the runner reruns failed cases and drops those extra attempts from its totals. The results are also hard to interpret when nobody knows whether the saved grade, transcript and token usage belong to the first attempt or a later one. Both points are settled at the start of `/claude-api hillclimb`, the eval-driven improvement loop: find out which attempt gets recorded, and make every retry visible in cost accounting.